To get contracted rates into developers' Claude Code cost figures, an administrator distributes them through managed settings, choosing among a policy helper, `managed-settings.json`, an MDM policy, and server-managed settings. The entry being deployed is `modelPricing`, supported from Claude Code v2.1.242. Deployment is not a one-time job: after the organization's contract changes, the administrator needs to revise `modelPricing` with the new terms.